Each vintage postcard that a collector runs through his cataloguing script comes back with two descriptions. He adapted the script from Anthropic's Python vision example for the Claude Messages API and kept everything in it.

That example demonstrates two ways to deliver one picture, so it makes two separate requests to `claude-opus-5-6`. The image blocks differ like this:

```python
# First request
{"type": "image", "source": {"type": "base64", "media_type": image_media_type, "data": image_data}}
# Second request
{"type": "image", "source": {"type": "url", "url": image_url}}
```

They are alternatives, not stages, and working code should choose one source type and make a single call. Postcards scanned to his laptop suit `base64`, which embeds the encoded bytes in the request. Cards listed online with an image address suit `url`. Deleting the unused `messages.create` call and its `print` leaves one description per card.